`timeout_error` is one way a dynamic workflow run can end after a `user.interrupt` in Claude Managed Agents (beta). Following the interrupt, the session's runs might pause or might keep running, and their events might not show which happened. A paused run's lifetime might keep passing, so the run can end with this error even though it was paused.